**What stands behind trust in MCP Registry listings?**

*I've run package feeds before, so my first question about the official MCP Registry is trust. How do publishers authenticate, and does anyone deal with bad entries?*

Publishing and trust are in the scope of the MCP Registry Working Group, the group that maintains the official catalog of Model Context Protocol servers. Its charter names these authentication flows: GitHub OAuth, GitHub OIDC, and DNS/HTTP verification. Namespace ownership is part of the same area of responsibility. For problem entries, the group's scope includes moderation tooling and community-driven flagging. One limit is worth knowing as you assess trust: the working group does not rank server implementations or choose between them on behalf of MCP clients or end users.